**What can Claude actually see once I connect the ShipBob connector?**

The ShipBob connector, listed in the Claude marketplace, gives Claude live access to four kinds of data on your ShipBob account: orders, inventory, products and shipments. That access spans every channel and every fulfillment center on the account, so a question is not limited to one channel or one location. If your stock sits in several ShipBob fulfillment centers and your orders arrive through more than one channel, Claude can draw on all of them through the same connector. ShipBob's tagline for the listing is "Your orders, inventory, and shipments from any prompt."